# Annotated change: updating the tools of a Claude Fable 5.2 agent (Python)

This agent runs on the Claude API, builds its own `messages` array, and uses both computer use and the advisor tool (beta). These are its values after the change:

```python
executor_model = "claude-fable-5-2"                    # (1)
advisor_model = "claude-fable-5-2"                     # (2)
computer_tool = {"type": "computer_toolset_20260801"}  # (3)
```

**(1)** The executor is the model that runs the request. It was `claude-fable-5-1`.

**(2)** This value goes in the `model` field of the advisor tool definition. A Claude Fable 5.2 or Claude Mythos 5.2 executor takes only `claude-fable-5-2` or `claude-mythos-5-2` there. An advisor left on Claude Fable 5.1 or Claude Mythos 5.1 causes a 400 error.

**(3)** The toolset replaces `computer_20251124`, which Claude Fable 5.2 and Claude Mythos 5.2 reject with a 400 error everywhere except Amazon Bedrock. The new entry has no `name` or display dimensions, and the earlier computer use beta header is dropped. The agent loop needs updating for the toolset as well.

**Where to apply it.** Changing the advisor's `model` edits `tools`. Sending earlier thinking blocks back after such an edit fails the prefix check, so use the new values in new conversations.

**How to verify it.** Run a session with the `thinking-binding-controls-2026-08-01` beta header and `prefix_mismatch_behavior: "drop_block"`. Log `input_transformations`, then fix every `prefix_binding_mismatch` entry.

**What to ship.** The setting, `thinking.block_binding.prefix_mismatch_behavior`, defaults to `"error"`, which turns a mismatch into a 400. Use `"drop_block"` in production only as a stopgap while the edits get fixed, because dropping blocks can raise output tokens. Monitor the 400 errors or the `input_transformations` entries, according to the value you chose.